`mode` set to `ro` on an `allowedWorkspaceFolders` entry in Claude Desktop on 3P lets Claude view the folder but not change it. In Code this mostly limits file tools. On the device, file tools cannot change the folder but shell commands can. Over SSH or in WSL the same holds, except that shell commands are partly limited where Claude Code's sandbox runs, and nothing is enforced on Windows hosts. A folder that must not change should be protected with operating system permissions.

```json
{"path": "~/reference", "mode": "ro"}
```